At a three-person startup, Jonah is wiring up a bot that reviews pull requests, and he wants an efficient model for it. His settings screen also needs a one-line caption for each Sonnet option.

The Claude Messages API selects a model through the `model` body parameter of `POST /v1/messages`. Three Sonnet values share a description: `claude-sonnet-5-6`, `claude-sonnet-5-5` and `claude-sonnet-5` are each an efficient model for coding and agents. The value `claude-sonnet-4-6` has a different one, the best combination of speed and intelligence. A review bot is a coding agent, so the shared description fits Jonah's case, and his captions need only two distinct sentences.

```json
{
  "model": "claude-sonnet-5-6",
  "max_tokens": 1024,
  "messages": [{"role": "user", "content": "Review this diff."}]
}
```